A new version of an organization plugin is created by POST /v1/organizations/plugins/{plugin_id}/versions, and a GET on that identical path lists the plugin's versions. The Anthropic Go SDK exposes the POST as `client.Organization.Plugins.Versions.New`, producing one `*anthropic.PluginVersion`, and the GET as `client.Organization.Plugins.Versions.List`, producing a `*pagination.PageCursor[anthropic.PluginVersion]`. In the code, `body` is a prepared `anthropic.OrganizationPluginVersionNewParams`, and `pluginID` identifies the plugin for both calls.

```go
version, err := client.Organization.Plugins.Versions.New(ctx, pluginID, body)

var query anthropic.OrganizationPluginVersionListParams
versions, err := client.Organization.Plugins.Versions.List(ctx, pluginID, query)
```